A plumber's longtime customers know that she writes bluntly. If an email from her opened with "hope this finds you well," they would suspect she had not typed it, and she wants drafts that avoid giving themselves away like that.

Anthropic's Small Business plugin treats this as the most important part of capturing an owner's style. Its shared file `voice-profile.md` lists ten traits to extract from the owner's writing and says the never-dos matter most. Never-dos are the words and structures that are absent from every writing sample.

The reasoning is that if an owner has never once written "circle back," "reach out to see if," or "hope this finds you well," those phrases are instant tells that someone else wrote the message. Such phrases go under "Never uses" in the profile. In the file's worked example, that list includes "touch base," "leverage" and any sentence over about 25 words.